**`was sent without your stored credentials` on macOS**

```text
A request to MCP server "<name>" was sent without your stored credentials, so the server rejected it. The credentials are available now. Try again.
```

This error occurs in a Claude Code non-interactive run (`claude -p`) or an Agent SDK run on macOS. The keychain became readable after a request had already gone out without the stored MCP sign-in, and that request failed. Before v2.1.307, such a run on a Mac with a locked login keychain reported the server as needing authentication instead.